Priya, a backend developer, hears from a teammate that a bug which has been annoying her in Claude Code was fixed recently. She set the tool up months ago and has no idea whether her copy already includes the fix.

One terminal command tells her which version of Claude Code is installed:

```
claude --version
```

She can then compare the number with the Claude Code changelog, the release notes that list new features, improvements and bug fixes by version. Longer releases there are grouped by type of change, and long lists of improvements and bug fixes are collapsed, so she may need to expand a list to find the entry. Each release appears under its version number, such as 2.1.361, dated January 6, 2027, which lets her see whether her installed version is older than the one with the fix.